The mode selector at the bottom of the Claude for Google Workspace sidebar (beta, in Docs, Sheets, and Slides) has two settings. "Ask before edits" is the default: Claude explains in plain language what it is about to do and waits for a click on "Allow." With "Accept all edits," Claude carries out ordinary content edits without stopping. Even in that mode it pauses for approval on anything involving links, external images, web addresses, or someone's access to the file.